**Q: A colleague says only the Opus family can take a new effort level mid-thread on the Claude API. True?**

That's too narrow. Per-message effort, which sets a new level for later turns through an empty `system` message with `output_config.effort`, is in beta in the Messages API on the Claude API for ten models across five families:

- Claude Fable 5.2 and Claude Fable 5.1
- Claude Mythos 5.2 and Claude Mythos 5.1
- Claude Opus 5.6, Claude Opus 5.5 and Claude Opus 5
- Claude Sonnet 5.6 and Claude Sonnet 5.5
- Claude Haiku 5.5

Send the `mid-conversation-output-config-2026-07-01` beta header. Watch the thinking setting too: Claude Opus 5 and Claude Haiku 5.5 with `thinking: {"type": "disabled"}`, and Claude Sonnet 5.5 with `thinking: {"type": "between_tools"}`, return a 400 error on an effort change.